**Trying a different system prompt for one session, from a file**

A developer may want to launch a Managed Agents session whose agent uses the instructions in `prompt.txt`. Putting `"@./prompt.txt"` in `agent.system` of a stdin body to `ant beta:sessions create` does not work, because the Anthropic CLI leaves the file unread there and submits the path string. The working route moves the agent object to the `--agent` flag, with the agent's ID in place of the dots:

```sh
--agent '{type: agent_with_overrides, id: ..., system: "@./prompt.txt"}'
```